Priya's overnight job removes a batch of old Claude projects for her university department. In the morning, the log shows that most deletions went through, but three came back with status 409. The IDs are correct and the same credentials worked for every other request, so she cannot see what sets those three apart.

The explanation is a precondition of the Delete project endpoint in Anthropic's Compliance API, `DELETE /v1/compliance/apps/projects/{project_id}`. A project can be deleted through it only when no chats are attached to it. When chats exist, the endpoint answers with 409.

So Priya's three failures are projects that still have conversations attached. She changes the job to treat a 409 from this endpoint as "chats still attached" and to list those projects in a separate report. Each one can be deleted once it has no attached chats.